# Questions when reviewing resolved increase requests in Claude Enterprise

These answers concern spend limit increase requests, which members submit in claude.ai to get a higher usage credit cap, as seen through the Claude Enterprise Admin API (public beta, Enterprise plans with usage credits enabled).

**Why is a request `approved` when nobody approved it?**
Explicit approval, which writes a per-user limit at the admin's amount, is one of three causes. The status also results from another admin action that makes usage credits available, such as raising a seat-tier limit or enabling usage credit billing, or from Anthropic support raising a limit for the organization.

**How can I tell who acted?**
Read `resolved_by`. A `user_actor` is an admin who acted in claude.ai, whether directly or through an auto-resolving action such as raising the member's limit there. A `scoped_api_key_actor` means that the Admin API resolved it. The field is `null` for pending requests, for support resolutions, and when the admin's account was later deleted.

**What does each actor contain?**
A `user_actor` has `user_id` (accepted by `actor_ids[]`), `name` and `email_address`. Both of the latter are `null` for deleted accounts, and `name` is also `null` when unset. A `scoped_api_key_actor` has `scoped_api_key_id`, prefixed `apikey_`. The key may be deleted or revoked by now, so keep the ID as history and tolerate lookup failures.

**Our script raised a limit. Why is the request still `pending`?**
`POST /v1/organizations/spend_limits` doesn't transition pending requests. `POST /v1/organizations/spend_limit_increase_requests/{id}/approve` writes the same per-user row and resolves the request.

**Why did the member get no email?**
Anthropic emails members on approval or denial by default. An approve or deny call that passed `suppress_notification: true`, for example because your own system notifies members, suppresses that email.